**Checking custom tool calls before your application runs them**

To approve every custom tool call from a Claude Managed Agents agent personally, give the tool the `always_ask` policy. To have the server do the checking on each call, choose `auto`. Both values are permission policies, available for custom tools since December 9, 2026. Setting one also calls for care in client code, because your application should execute a call only when that call is allowed and skip any that isn't.